The founder of a three-person startup notices that the company's prepaid balance with Anthropic no longer tops itself up, and he wonders whether somebody switched that off. The Compliance API's activity feed answers this, provided he asks for the right family of types, because there are two. For an API prepaid organization, `prepaid_auto_recharge_updated` records a change to auto-recharge settings and `prepaid_auto_recharge_disabled` records auto-recharge being disabled. Prepaid usage credit auto-reload is logged separately, as `prepaid_extra_usage_auto_reload_enabled`, `prepaid_extra_usage_auto_reload_disabled` and `prepaid_extra_usage_auto_reload_settings_updated`.

```
GET /v1/compliance/activities?activity_types[]=prepaid_auto_recharge_disabled&activity_types[]=prepaid_extra_usage_auto_reload_disabled
```

Asking for both "disabled" types at once shows him which of the two was turned off. If neither appears, he next checks the two types for updated settings.